The CockroachDB plugin for Claude Code has a marketplace listing that suggests prompts to try once the plugin is installed and its connection variables are set. They include "List all tables in my database and describe their schemas", "Analyze the EXPLAIN plan for this slow query and suggest indexes", "Review my schema for write hotspot risks" and "Help me plan a multi-region deployment for this cluster".